Most of a product launch coordinator's day goes to sorting messages, getting ready for meetings and updating project records. Before she spends effort automating any of it, she wants to know what someone in a similar job actually got back. Kate Hostetler, Senior Product Marketing Manager at Miro, gave her own estimate in a Q&A with Anthropic about Claude Cowork. Her automations cover three chores: triaging Slack and email, prepping for meetings, and keeping projects documented. Taken together, she said, they "easily save me several hours a day," and she added that the time back is real. The figure is Hostetler's personal account of her own work at Miro, but the three chores match the coordinator's list closely.